**Q: I can't find a "list" scope for custom fields in Zoom Contact Center address books. Does the ordinary read scope handle that?**

It does. In the granular scopes reference of the Zoom plugin from Anthropic's knowledge-work-plugins repository, address book custom fields have no separate list scope. A single scope, `contact_center:read:address_book_custom_field:admin`, is listed for three endpoints: getting an address book's custom field, listing an address book's custom fields, and listing a contact's custom fields. Changes use other actions on the same resource. Creating a field takes `contact_center:write:address_book_custom_field:admin`, updating one takes `contact_center:update:address_book_custom_field:admin`, and deleting one takes `contact_center:delete:address_book_custom_field:admin`.